The monthly spend cap of a Claude API usage tier pauses API usage once an organization reaches it. The pause lasts until 00:00 UTC on the first day of the next month. An organization does not have to wait that long if it requests a higher limit sooner, and moving to a higher tier restores access.